Alan, an organization owner at an emergency management office, reaches the last step of linking Claude to an incident log. A checkbox asks him to confirm an address, and it shows two addresses where he expected one.

This confirmation belongs to adding a connector in Claude for Government, a link between Claude and a Model Context Protocol (MCP) server. It appears on the final step with either **OAuth (members sign in)** or **OAuth (pre-registered app)**. It asks the administrator to confirm that the server address is exactly the one intended, because members are sent to a sign-in page that the server chooses. When sign-in happens somewhere other than the server itself, the checkbox names both the sign-in address and the server address. Alan set a tenant ID for a Microsoft Entra app, which is such a case. He checks both addresses against his records before ticking the box.